Technicians use a repair-guide app in basements with weak signal, and Claude's streamed answers sometimes cut off mid-sentence. The developer expected an automatic retry, but none happens.

The app's Go backend uses the SDK thread helper for message threads, a beta Claude API feature that stores the conversation server-side. When a stream ends partway through a response, the helper keeps the finished blocks and whatever text arrived. It does not retry by itself.

What happens next is her choice. If the technician types a follow-up, that turn sends the full conversation in a new create request, which starts a new thread. If she would rather resend the interrupted turn, she calls the send method with no messages. That method is `Send()` in Go and C#, `send_message()` in Ruby, and `send()` in the other SDKs. With a strict tool or a JSON output format, she instead starts a new thread that leaves out the response.